A technical writer is updating her company's internal guide to the Model Context Protocol (MCP) community. Notes from September 2026 say that an agent-focused working group handles Tasks, while a newer colleague says that no such working group covers them. She needs the timeline to fix the guide.

Both statements fit the history of the MCP Agents group. It received its initial charter on 2026-08-04 as the Agents WG (Working Group). On 2026-10-16 it was converted to an Interest Group, and its Tasks scope moved to the Tasks and Events WG. The September notes predate that change. Her guide should call the group the MCP Agents Interest Group and should direct Tasks questions to the Tasks and Events WG, which owns them. The Agents Interest Group provides use cases and requirements to that group as input.